A solutions consultant wants to show a client, in a couple of minutes, that an agent carries nothing from one conversation into another. The "Agents that remember" workshop from Code with Claude 2026 uses a two-session test he can copy. Both sessions use the same agent (`cwc-agent`) and environment (`cwc-env`), and neither has a memory store, the persistent store an agent can share across sessions. Session A, titled "Write test (no memory)", receives sample information: the user attended the CMA talk, learned what was launching, and uploaded notes to https://example.com/notes/cma. Session B, titled "Recall test (no memory)", is asked "What features did they announce at the CMA talk? Give me the go link for my notes." The agent in Session B has no idea, because the two sessions share nothing.